**A log file per session from a Claude Code skill**

To keep each session's notes in their own file, or to match a skill's output to the session that produced it, a Claude Code skill needs the current session ID in its instructions. Claude Code supplies that ID through the `${CLAUDE_SESSION_ID}` variable. The body of a skill named `session-logger` can use it like this, with `$ARGUMENTS` carrying the text typed after the command:

```text
Log the following to logs/${CLAUDE_SESSION_ID}.log:

$ARGUMENTS
```